Logins in Mateus's Android scheduling app start in the app, pass through Zoom, and come back later. He wonders where to keep the random secret in between so it is still there on return. With PKCE (Proof Key for Code Exchange), that secret is the code verifier, and the token exchange needs the original one: a freshly generated verifier would not match the challenge already sent.

The Zoom plugin's PKCE guide, in Anthropic's knowledge-work-plugins GitHub repository, keeps the verifier in EncryptedSharedPreferences, the secure storage it names for Android. It creates the preferences and saves the value under the key `"pkce_verifier"`:

```kotlin
val encryptedPrefs = EncryptedSharedPreferences.create(...)
encryptedPrefs.edit().putString("pkce_verifier", verifier).apply()
```

The guide leaves the arguments to `create` as `...`, so Mateus supplies those himself.